**Artifact (Claude Code)**

An artifact is a live, interactive web page that Claude Code publishes from your session to a private URL on claude.ai. It lets you see output visually, or share it, instead of reading terminal text. When the session republishes, the page updates in place. The sharing options available for an artifact depend on your plan.